A curriculum director wants to be sure that classroom checks start from actual standards data whenever that data is within reach, and that nothing is drafted first and matched to a standard afterward. Her teachers use Claude for Teachers, which includes the Learning Commons Knowledge Graph connector, a link to academic standards across all 50 states and the progressions beneath them.

Step 2 (Ground in the standard) of Anthropic's `k12-check-for-understanding` skill sets the order she is looking for. When the Knowledge Graph is connected, Claude is told to follow the reference file `references/learning-commons-kg.md` and to call the tools before designing anything. The skill treats not calling them when connected as a critical failure. The rule is conditional on the connection: when the tools are not available, the skill follows a separate path and still works fully.